A freelance web developer is setting up automated review for a client's online shop and is unsure what to ask the reviewer to look for. The basic auto-review example for Claude Code Action, a Claude Code action for GitHub pull requests and issues, supplies a starting list. In `docs/solutions.md` of anthropics/claude-code-action, the `prompt` includes:

```
Please review this pull request with a focus on:
- Code quality and best practices
- Potential bugs or issues
- Security implications
- Performance considerations

Note: The PR branch is already checked out in the current working directory.
```

Claude is given four areas of focus: quality and best practices, possible bugs or issues, security implications and performance. The closing note tells Claude where the code is. The workflow runs `actions/checkout@v6` before the action, and the guide lists the pre-checked-out PR branch among its key configuration points.